Section 3, Grant of Patent License, of the Anthropic SDK for Rust's Individual Contributor License Agreement v2.2 has the Contributor give Anthropic, PBC and recipients of software it distributes a license to make, have made, use, offer to sell, sell, import and otherwise transfer the Work (the company's products). The license is perpetual, worldwide, non-exclusive, no-charge, royalty-free and irrevocable except as section 3 itself states. It reaches only patent claims licensable by the Contributor that are necessarily infringed by the Contribution alone or by its combination with the Work to which it was submitted.